Staff at a coworking-space management product use Claude for internal release notes, and those calls share an AWS account with every customer's Amazon Bedrock traffic. Only some of the customers qualify for the no-retention offer that the company is preparing.

One account can't hold this mix. Zero data retention (ZDR) on Amazon Bedrock applies to a whole AWS account: after you opt the account in to AWS's trusted access program, ZDR covers everything that it sends to the models in that program.

The team therefore needs two accounts. The first carries only end customers who have been checked and marked as eligible. The second carries the company's own usage, such as the release notes, and the end customers who aren't eligible, and it is not opted in. Order matters as well: opt in only after all traffic that isn't eligible has left the first account.